**Q: I deployed `allowManagedHooksOnly: true` in the managed settings file on every laptop, yet users' hooks still run in Code sessions. We use a Claude apps gateway. I assumed the local file always wins?**

It doesn't in this setup. In Claude Desktop on 3P, Code sessions that get server-managed settings or a Claude apps gateway's `code` settings ignore the device's Claude Code managed settings file by default. The file therefore doesn't stop users' hooks in those sessions.

Add the same keys, such as `allowManagedHooksOnly`, to the server-managed settings or the gateway's `code` settings too. Leave the `parentSettingsBehavior` in those settings as it is. Before making the change, consider its reach: those settings also apply to Claude Code outside Claude Desktop, such as in the terminal.